**Unified Claude opening after November 10, 2026 in Claude Desktop**

Launches after 12:00 PM PT on November 10, 2026 open Unified Claude in third-party Claude Desktop deployments that never set `desktopHome`, under a change that v4.29.0 made on 2026-10-27. The current view stays when Cowork is on and `chatSessionRetentionDays` is set but `coworkSessionRetentionDays` is not equal to it. Where Cowork is on and the switch to Unified Claude does happen because `desktopHome` is unset, two settings stop doing anything: `chatTabEnabled` and `chatAdvancedFileAnalysisEnabled`.